Two student developers are building a course-catalog adviser for their university's engineering society. They have drawn the cycle on a whiteboard: send the question to Claude, look up whichever course it asks for, hand back the data along with its reasoning, and repeat until an answer arrives. Neither wants to maintain that code after exams begin.

Claude Platform's tool runner runs this same loop for them. Written by hand against the Claude API, the loop appends each response whole so that its thinking blocks go back unchanged, builds a `tool_result` block for every `tool_use` block, and sends another request while `stop_reason` is `"tool_use"`. A slip there has consequences: if the loop edits or rebuilds thinking blocks, the API returns a 400 error. With the tool runner, the students don't write the cycle of calling Claude, running tools and returning results themselves.